**Worked example: tagging 4,000 support tickets against one long style guide**

A team wants Claude to tag 4,000 tickets. Every request starts with the same long tagging guide and ends with one ticket. The shared opening text is the prefix, and prompt caching lets the API resume from a stored prefix instead of processing it again. Because the work is not urgent, the team sends it through the Message Batches API, which handles requests asynchronously.

The team first marks the prefix. Caching of message requests is opt-in through `cache_control`, which can sit at the top level of a request or on individual blocks. Here it goes on the guide, the last block that is identical in every request.

Sending all 4,000 requests at once leaves hits uncertain. Batch requests can be processed concurrently and in any order, so cache hits in a batch are best-effort.

The team then chooses a lifetime. Batch requests commonly take between 5 minutes and 1 hour to complete, so the 1-hour cache can improve hits and is typically better than the 5-minute cache. A 1-hour write costs 2x base input tokens, while a 5-minute write costs 25 percent more than base.

The most cost-effective sequence runs as follows:

1. Collect the 4,000 requests that share the guide.
2. Submit a batch containing only ticket 1, with the guide marked as a 1-hour cache block. This writes the guide to the 1-hour cache.
3. Monitor that job, since monitoring is how the team learns that it has completed.
4. As soon as it completes, submit the other 3,999 requests.

Afterward, `cache_read_input_tokens` in the usage shows how many tokens were read from the cache. Hits remain best-effort even with this sequence.